An ID such as "vlt_01ABC..." identifies a user's credential collection, or vault, in Claude Managed Agents (beta). It arrives in a full record that also has `created_at`, `updated_at` and `archived_at` fields, the last being `null` in the example response for a new vault. If you want to find your own user again from that record, attach an optional tag through `metadata` (`Metadata` in Go and C#). The Python SDK method that produces the record is `client.beta.vaults.create`:

```python
vault = client.beta.vaults.create(
    display_name="Alice",
    metadata={"external_user_id": "usr_abc123"},
)
```